Answering an employment question under the right jurisdiction's rule starts with knowing where the employer has people. In Anthropic's employment-legal plugin, that jurisdictional footprint is kept in `~/.claude/plugins/config/claude-for-legal/employment-legal/CLAUDE.md`. Loading it is step one of the instructions for Claude, which go on to require identifying the jurisdiction at issue, giving a cited answer under its rule, and flagging close calls or law that is in motion. These instructions come from the wage-hour-qa skill in anthropics/claude-for-legal.